**Walkthrough: A Signal-Exploration Session with Claude Code**

This walkthrough follows the signal-exploration workflow that Anthropic describes for quantitative researchers in its guide "The AI Investment Firm". A signal here is a candidate trading idea written as code, and a backtest evaluates it on historical data. The guide considers this field a natural fit for Claude Code, since the data is structured, writing and running code makes up most of the job, and the backtest supplies the feedback loop.

**Setup.** Claude Code runs inside the research codebase. It has a standing brief that describes three things: the data catalog, the backtester, and the coding conventions.

**The session, in order:**

1. At the start of the session, Claude checks a new dataset for gaps, survivorship, and point-in-time integrity.
2. It explores feature-engineering ideas.
3. It codes the signal.
4. It writes the data-quality checks.
5. It runs the backtest.
6. It reports Sharpe, drawdown, and turnover in the tear sheet, the summary of the backtest's results.

Data quality appears twice in this sequence. Claude inspects the new dataset before any signal work begins, and it later writes data-quality checks after coding the signal and before running the backtest.

**Working in parallel.** A researcher is not limited to one session at a time. The guide says researchers often run several sessions in parallel, and their requests vary in depth: they ask Claude Code for quick answers as well as for long, careful analysis.